Before a weekly partners' meeting, a fund accountant needs to say what the firm holds in custody, what it holds at this moment, and how much it has made or lost, across several Clear Street accounts.

The Clear Street Studio connector for Claude covers all three under what its marketplace listing calls "Holdings and P&L." Through it, a user can view custodial holdings, real-time holdings and P&L (profit and loss) summaries across their accounts. He doesn't have to pull a report for each one; he asks Claude in plain language, for instance "Summarize P&L for my entity this month," one of the listing's own example prompts. He needs a Clear Street Studio login with AI connector access enabled, and Claude sees only the accounts and data that his Studio permissions allow.